Anthropic's Claude Opus guide "Using LLMs to secure source code" (May 27, 2026) says models may inflate severity because they lack context. They may not know which inputs an attacker controls: a SQL injection is critical if triggered by an unauthenticated request but a non-issue if triggered by an admin-only config file. They may also miss compensating controls, such as an upstream WAF (web application firewall) or authentication. The guide's solution is a threat model during triage; stating "we trust authenticated clients" can simplify or remove a whole class of criticals. One team curbed overconfidence by giving its triage agent the discovery agent's threat model.